A deal lawyer does only acquisitions today but expects to take over board meetings next year. He doesn't want to answer questions about minutes now, and he doesn't want to lock himself out either. In the cold-start interview of the corporate-legal plugin, from Anthropic's anthropics/claude-for-legal repository, the modules (practice areas) he selects determine which sections are built in his practice profile and which skills become active. Interviews for unselected modules are skipped entirely, so picking only M&A skips the board, public company and entity management interviews. The skill notes that more than one module is common and that all four is not unusual for a GC. A module can be added later with `/corporate-legal:cold-start-interview --module [name]`, which for board work is:

```
/corporate-legal:cold-start-interview --module board
```